**Q: What did Amazon Bedrock actually do for SK Telecom's launch?**

Anthropic's case study credits Amazon Bedrock with two things in SK Telecom's deployment of Claude. Bedrock enabled SK Telecom (SKT) to serve its custom models, and it rapidly scaled resources to ensure a stable launch of large-scale services built on large language models (LLMs). The case study also points to the working relationship between the vendors: close collaboration between AWS and Anthropic facilitated swift issue resolution and an efficient deployment process. SKT's Eric Davis, Head of AI Tech Collaboration Group, said his company dedicated a lot of effort to reaching the required performance on Bedrock.